**Q: How do I get Claude's financial analysis back as a table instead of paragraphs?**

Ask for it in the prompt. Financial analysis prompts to Claude should include your output format preference, whether that is a table, bullet points or a narrative (a write-up in prose). For example: "Retrieve the last 8 quarters of revenue and EBITDA margin for these 5 software companies: CRM, NOW, WDAY, TEAM, and ZM. Present the results as a table." If you would sooner have a short list or a written explanation, change the final sentence to ask for bullet points or a narrative. Format belongs alongside tickers, metric names and time periods as a standard part of the request.